**Q: I've been reading about the CLAUDE.md audit in the claude-md-improver skill. My understanding is that each category has a few fixed score levels in steps of five. Have I got that right?**

Yes. The rubric of the claude-md-improver skill, part of the CLAUDE.md Management plugin in anthropics/claude-plugins-official, describes score levels five points apart. The two criteria worth 20 points, Commands/Workflows and Architecture Clarity, have five levels each: 20, 15, 10, 5 or 0. The four criteria worth 15 points have four levels each: 15, 10, 5 or 0. Those four are Non-Obvious Patterns, Conciseness, Currency and Actionability. A score of 15 therefore means different things in the two groups. It is full marks for Currency, but one step below the top for Architecture Clarity.